# How to set up an iPhone Duo simulator in Claude Code Desktop

The iOS Simulator pane streams a simulated Apple device next to your conversation in Claude Code Desktop. It is in public beta on macOS for Pro, Max, Ultra, Team, and Enterprise plans, except Enterprise organizations with a HIPAA configuration enabled, and it is unavailable with a third-party provider. One of the devices it supports is the iPhone Duo, which you can fold into three poses: closed, half open, and open.

**1. Update Claude Desktop.** The pane works from v1.24012.0, but the iPhone Duo needs v4.29.0 or later. Open **Claude > Check for Updates…**, then restart the app.

**2. Install a recent enough Xcode.** You need Xcode 27.1 or later together with its iOS simulator runtime, which contains the iPhone Duo simulator. For Xcode 27.1 that runtime is iOS 27.1. Download it from Xcode's Components settings if you don't have it.

**3. Select that Xcode if you have several.** The pane uses the install that `xcode-select` points at. If yours is installed as `/Applications/Xcode-27.1.app`, run:

```bash
sudo xcode-select -s /Applications/Xcode-27.1.app
xcode-select -p
```

The second command prints the selected install's Developer folder. Quit and reopen Claude Desktop afterward.

**4. Open the device.** Either switch the pane to the iPhone Duo yourself or name it when you ask Claude:

```text
Run the app on the iPhone Duo simulator and check the settings screen closed, half open, and open.
```

When no iPhone Duo appears among the listed devices, go to the end of the list, select **Add simulator…**, and choose an iPhone Duo device type.